# How to start the ACME Mobile telecom demo in commerce-agents

ACME Mobile is the telecom example in Anthropic's GitHub repository anthropics/commerce-agents. It has one API and two web apps, a storefront and a merchant portal.

**1. Decide whether chat is needed.** Chat needs `ANTHROPIC_API_KEY`, set in the repo-root `.env` or in the environment. Browsing the catalog and using the portal's widgets work without it.

**2. Start the demo with the script.** One command brings up the API on port 8002 along with the web app you choose:

```bash
python scripts/run_demo.py telecom               # API :8002 + storefront :3002
python scripts/run_demo.py telecom --merchant     # API :8002 + portal :3102
python scripts/run_demo.py telecom --all          # both web apps over one API
```

With no flag the storefront comes up on port 3002. The `--merchant` flag starts the portal on port 3102 in its place, and `--all` runs both apps against a single API.

**3. Or start each piece by hand.** Run `npm ci` in `examples/` first, then launch the three processes:

```bash
uvicorn telecom.api.main:app --app-dir examples --reload --port 8002
(cd examples/telecom/storefront-web && npm run dev)     # :3002
(cd examples/telecom/merchant-web && npm run dev)       # :3102
```

**4. Choose how merchant changes get applied.** The merchant agent stages a change and the portal shows it on a preview card. By default the button on that card applies the change. Setting `MERCHANT_REQUIRE_HOST_APPROVAL=0` lets an approval given in chat apply it.